# Managing Skills: repository files with `ant apply`, or calls through the SDKs

Claude Platform offers a file-based route and a programmatic route for managing Skills.

The file-based route is `ant apply`, part of the `ant` CLI since version 1.30.0. It treats resources as code. A developer describes each resource in a repository file, runs the command, and approves the printed plan. Skills are one of five kinds of resource that it creates and updates; the others are agents, environments, memory stores, and deployments. The command writes a lockfile named `claude-lock.json`, which belongs in version control. When it is committed, subsequent runs locally or in CI update the existing resources instead of making new ones.

The programmatic route uses the client SDKs, where behavior depends on the version. A change on August 27, 2026, arrived in these releases:

| SDK | Version |
|---|---|
| Python | 1.2.0 |
| TypeScript | 0.122.0 |
| Go | 1.68.0 |
| Java | 2.59.0 |
| Ruby | 1.67.0 |
| C# | 12.44.0 |

In these versions, `client.beta.skills` stops sending the `skills-2025-10-02` beta header and returns the shapes that `client.skills` returns. Files changed in parallel: `client.beta.files` drops `files-api-2025-04-14` and matches `client.files`. The beta shapes still come back for any request that includes those headers.

Two further effects concern Skills alone. Calling `client.beta.skills.delete()` removes the Skill and every one of its versions. The beta Messages type that represents a container Skill reference is now `BetaContainerSkill`, and code that names `BetaSkill` for that reference needs updating.